**Leaving the beta namespace for computer use**

Desktop control through the Claude API no longer has to go through beta plumbing once an integration upgrades. Delete `anthropic-beta: computer-use-2025-11-24` if the old tool was `computer_20251124`, or `anthropic-beta: computer-use-2025-01-24` if it was `computer_20250124`. SDK users take out the setting that produced the header: `.addBeta()` for Java, `.add_beta()` for Rust, `Betas` for Go and C#, and `betas` otherwise. Requests then use the standard client's Messages API instead of the beta namespace. The version that works this way is `computer_toolset_20260801`.